A graduate student writes a small Windows program that joins a lab's video session and then waits. It runs without crashing, yet none of his event handlers are ever called. His code, built on the Windows Zoom Video SDK, looks like this:

```cpp
sdk->joinSession(context);
while (true) { Sleep(100); }  // No message pump!
```

The Zoom plugin's video-sdk skill, in Anthropic's knowledge-work-plugins repository, marks this as wrong. Delegate callbacks, the event methods of `IZoomVideoSDKDelegate`, never fire without a Windows message pump, which is a loop that processes Windows messages. His loop only sleeps. The skill shows the correct version:

```cpp
while (!done) {
    MSG msg;
    while (PeekMessage(&msg, NULL, 0, 0, PM_REMOVE)) {
        TranslateMessage(&msg);
        DispatchMessage(&msg);
    }
    Sleep(10);
}
```

The inner loop translates and dispatches the messages, `Sleep(10)` follows, and the whole sequence repeats until `done` is set.